**Q: A colleague told me Claude Managed Agents only runs on Anthropic's own API. We deploy through a cloud provider, so are we locked out?**

Your colleague's list is too short. Claude Managed Agents is offered on four platforms: the Claude API, Amazon Bedrock, Claude Platform on AWS, and Claude Models on Google Cloud (Anthropic managed). Its status is beta on all four, and its beta header is `managed-agents-2026-04-01`. One caution applies if your provider is Amazon Bedrock: some aspects of agent setup work differently there, so consult the Claude Managed Agents for Amazon Bedrock guide before assuming that the general setup steps carry over unchanged.